**`App`, `ontoolinput`, `ontoolresult` and `connect()`**

`App` is the MCP Apps SDK's JavaScript browser client, running inside an MCP App's UI. After creating an instance, assign `app.ontoolinput`, which receives the tool's `arguments`, and `app.ontoolresult`, where the host pushes the tool result. Then `await app.connect()` performs the handshake with the host. Set the handlers before connecting so the first tool-input and tool-result notifications aren't missed. Here `show` is the UI's own function for drawing a result:

```js
const app = new App({ name: "Dice View", version: "1.0.0" });
let lastArgs = { sides: 6, count: 1 };
app.ontoolinput = ({ arguments: args }) => { if (args) lastArgs = { ...lastArgs, ...args }; };
app.ontoolresult = show;
await app.connect();
```